**Design note: where Claude Academy learning lives**

Claude Academy, Anthropic's free learning site, attaches a person's learning to a Claude account rather than to an email address. Several rules fit around that arrangement.

*Any Claude account can hold learning.* Signing in with a free account is what saves progress and makes completion badges available. A paid plan isn't needed and neither is a work account, so a personal account is a valid home for a course history.

*The record goes where the authorization pointed.* Academy sign-in is an authorization at claude.ai, and enrollments are written to the account, and the organization inside it, that was active at that moment. Someone who authorized from a personal account has their enrollments there. Switching to company-attributed learning means signing out of claude.ai, signing in through the company's SSO (single sign-on), and re-authorizing Academy. The switch applies going forward, and earlier enrollments and progress stay on the personal account.

*Movement is limited to one case.* Courses on a personal account can be moved to an organization when that account shares its email address with the company sign-in. The learner signs in with the organization and makes the move from Your learning or the course's page. Different email addresses rule the move out.

*A job change has no transfer option today.* History on a personal Claude account stays with its owner. History on a company-managed account that the person is losing can't be moved, since merging accounts across different emails isn't supported. Completion badges that were already shared can still be verified at their public links.